**`conversation_id` and `gen_ai.conversation.id`**

`conversation_id` links several Anthropic SDK calls into one conversation in your OpenTelemetry traces. The SDK writes the value to `gen_ai.conversation.id`, and there is no ID by default. A Python example:

```python
message = client.with_options(
    open_telemetry={**client.open_telemetry, "conversation_id": "conv_42"}
).messages.create(
    model="claude-opus-5-6",
    max_tokens=1024,
    messages=[{"role": "user", "content": "Hello, Claude"}],
)
```

Keep secrets and personal data out of the value. It is exported in `content` mode, which includes prompts and responses in spans, and also in `metadata_only` mode, which omits them.